Receipts pile up for the office manager of an architecture firm, who would like software to handle expense claims while a person stays involved in the decisions. The developer she asks can study CMA_gate_human_in_the_loop, a guided tutorial for Claude Managed Agents whose running case is human-in-the-loop expense approval.

The tutorial builds the approval flow with two custom tools, `decide()` and `escalate()`. It also teaches what the example bank of the launch-your-agent skill calls the `requires_action` idle bounce. Like the other guided tutorials, it takes one primitive and covers it end to end. The notebook is among Anthropic's official cookbooks in the managed_agents/ folder of the anthropics/claude-cookbooks repository, rendered on platform.claude.com/cookbook.